**Which MCP methods do I need for finding a server's tools and running one?**

Two. The Model Context Protocol (MCP) defines these protocol operations for tools:

| Method | Purpose | Returns |
| - | - | - |
| `tools/list` | Discover available tools | Array of tool definitions with schemas |
| `tools/call` | Execute a specific tool | Tool execution result |

Send `tools/list` to learn what an MCP server offers; the definitions that come back include the schemas describing each tool. To run one of them, such as a flight search named `searchFlights`, send `tools/call`, and the server replies with the result of that execution.